An internal tools team at a telecom operator already shows Claude spending totals in its admin portal. Now it wants a second tab listing individual user actions, and a developer assumes the credential behind the first tab will serve for both.

The two tabs need two API families. Totals come from the analytics APIs, namely the Claude Enterprise Analytics API and the Claude Code Analytics API, which return aggregated usage and cost figures. Individual actions come from the Claude Compliance API, which returns per-event records. These families answer different questions, use different keys, and are provisioned separately.

The team should treat the new tab as its own setup job: enable the Compliance API for the organization, then create a Compliance Access Key or an Admin API key. Reading events at `GET /v1/compliance/activities` takes a key with the `read:compliance_activities` scope.